FTC v. Humor Rainbow/OkCupid (March 2026) is listed as an FTC enforcement trend in the Privacy Currency Watch, a reference file in Anthropic's privacy-legal plugin. As the file reports it, the case treated undisclosed sharing of user data with a third party for AI training as a §5 violation. The file says to flag the case in any review of a DPA (data processing agreement) or privacy policy that involves AI training pathways.